**Async tools: environment and version requirements**

Async tools, the Claude Managed Agents beta feature that lets an agent respond to messages while tool calls are running, depend on more than model support. A session that uses them also needs an agent environment, whose ID goes into the session creation request as `environment_id`, and the latest version of the SDK or the CLI. These two items come on top of supported models for the session's agent and for any predefined agents that it lists for subagents or workflows.